**Q: I've used plenty of REST APIs, so I'm guessing that for external key configs at Anthropic, a GET on the collection lists them and a GET with an ID returns one. Is that how it works?**

That's correct. Anthropic's beta Organization API offers both reads. List External Keys returns the external key configs in the caller's organization:

```
GET /v1/organizations/external_keys
```

Get External Key retrieves a single config, looked up by its ID:

```
GET /v1/organizations/external_keys/{external_key_id}
```

Both calls cover configs in the caller's organization. Use the first to see which configs exist there, and the second when you already have the ID of the config you want and can put it in place of `{external_key_id}`.